While planning a community choir's spring concert with Claude, Ines decides that the soloist prefers morning rehearsals, and she wants that detail to still be around next month. She keeps her personal journal in solstone and has connected it to Claude with the solstone connector.

All she has to do is ask Claude to remember it. With the solstone connector, a request to remember something makes Claude save a note in the user's solstone journal. The detail about morning rehearsals therefore lands in the same journal that holds Ines's people, projects and conversations, which is kept on her own computer. The connector's tool list includes `save_memory` and `recall_memory`. solstone's listing also says that every request Claude makes shows up in the journal.